`content` takes either a string or an array of `text` parts on `user`, `assistant` and `tool` messages in Claude's OpenAI SDK compatibility layer, and both forms are fully supported. For `function` messages, the supported form is a string. `assistant` messages have three ignored elements: content parts whose type is `refusal`, the `refusal` field, and the `audio` field. These rules apply to Chat Completions requests sent to the Claude API from an official OpenAI SDK.